# Questions and Answers: What Claude Does in Genspark's Super Agent

**What is Genspark?**
It is an AI workspace aimed at non-technical knowledge workers. From one prompt it produces slides, spreadsheets, documents, design posters or websites.

**What is the Super Agent?**
The Super Agent is the system that Genspark's product is built around. It launched in early 2025, and it relies on Claude to coordinate more than 150 specialized tools according to what the user requests.

**Does the Super Agent run only on Claude?**
No. Anthropic's customer story describes it as model-agnostic by design, with different frontier models assigned to different jobs.

**Which jobs belong to Claude?**
There are two central ones. The first is the agent loop, the process in which a model chooses each next step of a task. The second is code generation: behind the AI slides, AI spreadsheets and AI documents that a user sees, Claude writes the code that produces the final artifact.

**Which Claude model prompted the design?**
Claude Sonnet 3.7 did. Genspark co-founder and CTO Kay Zhu tried the agent loop with it at home in early 2025, when it was the newest Claude release.

**What did Zhu observe in that test?**
"To my surprise, it was very intelligent," he said of Claude Sonnet 3.7. "It knew when to stop and knew which tools to call. When some tool returned an error message, it would know what alternative way to try."

**Which of those behaviors mattered most?**
The story identifies the recovery from tool errors as the missing piece, and Genspark rewrote the product around it.